**Why did the command run even though my Claude Code hook exited 1?**

*I assumed any non-zero exit stops the tool, like a failing step in a shell pipeline. My `PreToolUse` hook exited 1 and Claude ran the command anyway.*

That assumption is wrong for Claude Code hooks: the blocking exit code is 2. An exit code other than 0 or 2, with plain text or nothing on stdout, is a non-blocking error, and so is a hook that fails to start. The action proceeds unless the hook is one whose failure blocks the action, such as a hook with `onFailure` set to `"block"`. When a `PreToolUse` hook fails and the call goes through, the terminal transcript shows a `<hook name> hook failed` notice. A few events differ: `WorktreeCreate`, for one, fails on any non-zero code.